**Q: I'm a paralegal at a small firm, not a lawyer. Am I right that the GleanMark plugin for Claude is meant for people like me too?**

Yes. The GleanMark listing in the Claude marketplace names four groups it is built for: trademark attorneys, paralegals, brand owners and researchers. Paralegals are named directly, alongside attorneys. The plugin connects Claude to live USPTO (United States Patent and Trademark Office) trademark filings and to Trademark Trial and Appeal Board proceedings and opinions, so a paralegal could ask who owns a mark or why an application was refused. A brand owner might ask whether a name is already taken in a category, and a researcher might ask how many applications were filed in a given year.